Transcription, recording, AI meeting assistance and quality monitoring are common use cases for headless bots on the Zoom Meeting SDK for Linux. Each of the four has its own numbered scenario describing a production bot architecture. In the partner-built Zoom plugin in anthropics/knowledge-work-plugins, the `meeting-sdk/linux` skill collects these scenarios in `concepts/high-level-scenarios.md`.